**How to Enable the Affinity MCP Server**

The Affinity MCP server is the link between Claude and the Affinity by Canva desktop app. Its configuration options are found inside Affinity.

*Before starting.* Check that the Affinity desktop app is on its latest version. The Claude marketplace listing for Affinity says that users need to stay up to date with it, so this is a continuing requirement and not a one-time check.

*Steps.*

1. Open Affinity by Canva.
2. Go to Settings, where the MCP Server configuration options are located.

*Keeping it active.* The server runs locally on your device, and it is only active when both Claude desktop and Affinity are running. Having Affinity open without Claude desktop does not meet that condition, and neither does having Claude desktop open while Affinity is closed.

*Authentication.* The server handles authentication through the Affinity by Canva desktop app. Canva manages that authentication when you are logged into the desktop app.

*A short checklist for review.*

- The Affinity desktop app is the latest version.
- You are logged into the Affinity by Canva desktop app.
- The MCP Server options under Settings have been configured.
- Claude desktop is running.
- Affinity is running on the device at the same time.